ory-auth-setup is a skill in the Ory Agent Plugin for Claude Code. It sets up a complete authentication system that uses Ory Network, with Ory Elements serving as the UI layer. Its description says to use it whenever the user wants to add features such as login, registration, account recovery or email verification.